**Q: We padded our routing prompt with filler examples just to reach the caching threshold on Claude Haiku 4.5. It's really about 900 tokens. Still necessary on Claude Haiku 5.5?**

Padding isn't needed for a prompt that size. Claude Haiku 4.5 required at least 4,096 tokens before a prompt could be cached, and Claude Haiku 5.5 lowers the minimum cacheable prompt length to 512 tokens. A prompt that falls between those two numbers and sets `cache_control`, the field that marks content for prompt caching, was too short on the older model and is cached on Claude Haiku 5.5. Your caching code stays as it is: the lower minimum takes effect without any change. The prompt does still have to set `cache_control` and reach 512 tokens.